**Where does the question go? How Anthropic employees route routine requests**

Anthropic's Enterprise AI Transformation Guide describes two ways the company keeps routine questions out of specialist queues. This guide sorts common situations by the route Anthropic says its employees take.

**The question concerns terms of service, a contract change or a compliance response.** Employees use Claude as a preliminary legal assistant rather than sending every question through legal teams. It helps them review terms of service, understand contract changes and draft compliance responses. Those drafts are for internal review.

**The matter is a complex negotiation.** This is the work legal teams focus on. Anthropic says that handling routine inquiries with AI assistance significantly reduces ticket volume to legal departments and lets legal teams concentrate on such negotiations.

**A new hire has a question they might hesitate to ask a colleague.** The route is Ask Claude, an internal knowledge assistant that Anthropic developed. It reaches all company documentation sources through MCP (Model Context Protocol) integrations. Typical onboarding questions include what an acronym stands for and how to get an employee verification letter.

**A technical team needs to debug an issue or locate technical documentation.** Ask Claude serves here too. Anthropic says technical teams particularly benefit because they avoid waiting on IT support queues.

In both the legal and the HR case, Anthropic reports fewer tickets reaching specialists. For its lean people operations team, the company says the substantial drop in volume from Ask Claude prevents burnout and frees HR professionals for higher-value work like strategic planning and employee development.